**Is Claude Managed Agents covered by ZDR?**

*I assumed session transcripts vanish once the agent finishes, and that ZDR applies. Am I wrong?*

Yes, on both points, with one exception. Claude Managed Agents (beta) is not eligible for ZDR (zero data retention). The exception is self-hosted Managed Agents under Legacy ZDR.

As for transcripts, a session is a stateful resource. Its transcript doesn't go away when the agent completes its work; it persists until you delete it. If you want a transcript gone, deleting it is a step you have to take.